# Troubleshooting: looking for the MCP group that owns Tasks

**Symptom.** You have feedback about the Model Context Protocol (MCP) Tasks extension, `io.modelcontextprotocol/tasks`, which provides durable asynchronous execution. Your notes say that Tasks belongs to the Agents WG (working group). They also mention a "Triggers and Events WG" that you cannot match to a current group name.

**Cause.** Both references describe an earlier arrangement. The group received its initial charter on 2026-03-24 under the name Triggers and Events WG. On 2026-10-16 it was renamed the Tasks and Events WG, and on that date the Tasks scope and its leads moved into it from the Agents WG. The Triggers and Events WG and the Tasks and Events WG are the same group at two points in time.

**Fix.** Treat the Tasks and Events WG as the owner of Tasks. Collecting implementation feedback on the extension is within its scope. The relevant work item is "Tasks stabilization and core protocol promotion", which is In Progress with Luca Chang (GitHub @LucaButBoring) as champion. The extension's repository is `modelcontextprotocol/ext-tasks`, and its specification is SEP-2663.

**What to expect.** If your feedback is about an unclear part of the Tasks lifecycle or a gap in conformance, it touches one of the group's success criteria. Ambiguities and gaps of this kind that block stabilization have to be either resolved or explicitly dispositioned. The criterion is limited to blocking issues, and an explicit disposition satisfies it just as a resolution does. The stabilization work item lists no target date, so no deadline for that work can be read from it.